deploy-state is an AWS SSM parameter at `/claude-code/infra/deploy-state` in Anthropic's archived riv2025-long-horizon-coding-agent-demo. Its value is a JSON blob, written by the `deploy-infrastructure.yml` GitHub Actions workflow after CDK deploys succeed. The blob contains four fields: `ApiUrl`, `FrontendBucketName`, `DistributionId` and `status`. The coding agent polls the parameter to know when the infrastructure is ready.